**The CA is gone but its origin is still unknown**

An Owner may have revoked a strange certificate authority (CA) from a Claude Enterprise MCP tunnel without anyone learning where it came from. The matter remains open in that case. Handling starts, alongside an Owner, with the steps for revoking an unused certificate, which begin by excluding an older CA still served by some install. Should no explanation emerge from that check, one more procedure applies regardless of the revocation: respond to a compromised MCP tunnel.